**I've sat through plenty of online courses that were all slides and left me with nothing usable. Does the Claude Academy course for scientists produce anything I'd keep using?**

It produces three things. In AI Fluency for Scientists (beta) on Claude Academy, you build a workspace where Claude already knows your research, so you can stop explaining it. You also build an agent that finds the new papers in your field and reports to you every week. The third item is a five-task benchmark, a repeatable test that shows whether a new model is better at your work. Most of the course's 40 lessons are hands-on exercises in Claude, each taking 2 to 7 minutes.